**Q: I thought `isLocalDevMcpEnabled: false` left plugin MCP servers alone. Why did some of ours stop after a Claude Desktop update?**

The reach of that managed configuration key grew in Claude Desktop v3.1623.0 (2026-10-20). Setting `isLocalDevMcpEnabled` to `false` began to also stop local MCP servers from three places:

- plugins, including your organization's marketplaces but not the org-plugins directory;
- Claude Code's `managed-mcp.json`, if the server used `${VAR}`;
- in Code, Claude Code's own configuration files.

Later releases relaxed parts of this. From v3.1623.4 (2026-10-22), a `managed-mcp.json` server with `${VAR}` only in its `env` values ran. In v20.24353.0 (2027-01-05), local servers of plugins that you require or install for all users began starting in Code sessions under `false`, unless `allowedPluginMcpServers` was set.